**Comparison: Three Kinds of Weak Submission**

A prior authorization request can be missing documents, yield low-confidence clinical data, or carry a bad code. The Intake & Assessment subskill of the Prior Authorization Review skill, from the anthropics/healthcare repository, treats each problem differently.

| Problem | What Claude is told to show | Effect on the review | Options offered |
|---|---|---|---|
| Documentation gap | Each gap with its criticality level and specific request | Medical necessity can still be assessed if gaps are non-critical | None listed |
| Overall extraction confidence below 60% | A "LOW CONFIDENCE WARNING" and the low-confidence areas | Continuing may result in a pend or denial | Continue, request additional documentation, or abort |
| Invalid ICD-10 or CPT/HCPCS code | An invalid code error | Automatic PENDING under rubric.md | Correct the code and retry, continue with PENDING, or abort |

The invalid code has the most fixed outcome. The skill's rubric.md file makes the status PENDING so that code clarification or a corrected submission can be requested. Low extraction confidence leaves the result open, and a non-critical gap does not block the assessment.

The outcome is stored in the `recommendation` block of `waypoints/assessment.json`. It holds a decision (APPROVE, DENY or PENDING), a HIGH, MEDIUM or LOW confidence level, a `confidence_score` from 0 to 100, a rationale, a `criteria_met` count in N/N form and the gap list. According to the skill's README, that recommendation is a draft that needs human review, and the AI in default mode recommends only APPROVE or PEND, never DENY.